While Anthropic reviews an application, the applicant can look up the result from the command line. The value to watch for is `eligible`, which signals that the company is approved as an Enterprise Frontier Safeguards (EFS) platform on Amazon Bedrock, the role for offering EFS to its own end customers. That status comes from the following AWS CLI call:

```bash
aws bedrock get-trusted-access-program \
  --program-identifier anthropic-efs-platform \
  --region us-east-1
```